`ProjectListParams` is the argument of two separate project analytics methods in the Anthropic Rust SDK, both in beta. `client.beta().organization().analytics().apps().chat().projects().list(...)` calls `GET /v1/organizations/analytics/apps/chat/projects` and returns `Page<BetaAnalyticsProjectActivity>`. `client.beta().organization().analytics().projects().list(...)` calls `GET /v1/organizations/analytics/projects` and returns `Page<BetaAnalyticsSessionProjectActivity>`. The endpoints and the item types differ even though the parameter type has the same name.

```rust
// params: ProjectListParams -> Page<BetaAnalyticsProjectActivity>
client.beta().organization().analytics().apps().chat().projects().list(params).await
```